Six jobs each have their own skill in one Claude marketplace plugin. Auditing every account email falls to `account-email-audit`, and age gates and country rules fall to `age-and-region-testing`. Repeatable checks of sign-up, reset and invitation emails belong to `auth-regression-pack`, while missing emails are handled by `email-delivery-troubleshooting`. Offer emails are covered by `marketing-email-testing` and mobile apps by `mobile-sign-up-testing`. The plugin that bundles all six is Proxy Mail QA.